**Q: I believe it's fine to run launch-your-agent's `/wrap-up` repeatedly, and that it won't try to redesign my agent. Have I got that right?**

You have. The `wrap-up` skill in anthropics/launch-your-agent is described as idempotent: running it again just refreshes the overview page and the tables. Its role is to report on a Claude Managed Agent build and suggest next steps, and it tells Claude not to re-litigate design decisions during the wrap-up. If you want to change the agent after seeing the recap, those changes go through `/launch-your-agent` or a plain conversation afterwards.